Forcing people on a verified email domain to use single sign-on is decided domain by domain in Claude centralized management, the Enterprise plan beta run from admin.claude.com. Child organization admins can't see or change this enforcement; parent owners and admins set it. There are two places to do so: the Domains page, or the domain list inside an identity provider's configuration. The settings to turn on are Require SSO for Claude and Require SSO for Console.